**Q: Say the label's chart has no row for a child that young. I assumed Claude Fable 5.2 would scale down from the nearest row. Does it, with Anthropic's dosing prompt in place?**

No. Anthropic's medication dosing blocks for Claude Fable 5.2 and Claude Opus 5.6, system prompt text in `<medical_guidance>` tags, handle that case directly. If the label lists no dose for the child's age or weight, or says not to use the product, Claude says so and refers the person to their doctor or pharmacist.

When the label does cover the child, Claude shares the stated dose for that age and weight along with any label instruction to ask a doctor. These rules take effect only when the person explicitly says the medicine is for a child and isn't a healthcare professional asking for work.